An orchestra librarian approves sheet-music rentals that an agent proposes, and the app then places the order itself. The developer wrote one reply builder with a single ID field for both the approval and the order result.

Claude Managed Agents names the call differently in those two events. The approval is a `user.tool_confirmation`, with `tool_use_id` and a `result` of `"allow"` or `"deny"`. The TypeScript reference custom tool loop uses `tool_use_id` there for every call type: custom, built-in and MCP. The outcome of a custom tool, one that the app runs itself, is a `user.custom_tool_result`, which uses `custom_tool_use_id`.

```typescript
await client.beta.sessions.events.send(session.id, {
  events: [{ type: "user.tool_confirmation", tool_use_id: call.id, result: "allow" }],
});
await client.beta.sessions.events.send(session.id, {
  events: [{
    type: "user.custom_tool_result",
    custom_tool_use_id: call.id,
    content: [{ type: "text", text: "Order placed" }],
    is_error: false,
  }],
});
```

Both events carry the same `call.id` value.